Tomás maintains an internal reporting script that reads incident data from PagerDuty. A colleague has handed him a different kind of credential, one issued to a user through OAuth, and he wonders how much of the script he has to rewrite.

One header has to change. The endpoint reference of the `pagerduty-api` skill, part of the `pagerduty` plugin in Anthropic's `claude-tag-plugins` repository, says that OAuth user tokens are sent in the Bearer form instead of the `Token token=` form:

```
Authorization: Bearer <token>
```

Everything else about the request is identical, so the paths, parameters and bodies in his script stay as they are. The reference mentions this detail because the skill's `SKILL.md`, whose Request setup part covers auth headers in general, does not include it.